**Q: New to this. In my PHP loop over a Claude Managed Agents stream I tried `echo $event->content` to show the agent's reply. Isn't that a string?**

No, it is an array. The agent's output arrives in `agent.message` events, and on those events `$event->content` holds a list of content blocks. Each block has a `type`. Read `$block->text` only from blocks whose type is `text`. With the PHP SDK's beta sessions API, where `$stream` comes from `$client->beta->sessions->events->streamStream()`:

```php
foreach ($stream as $event) {
    match ($event->type) {
        'agent.message' => array_walk(
            $event->content,
            static fn($block) => $block->type === 'text' ? print($block->text) : null,
        ),
        default => null,
    };
}
```

The `default => null` arm skips other event types. Add exit conditions for idle and terminated sessions to complete the loop.